Converting an existing Python tool definition for on-demand discovery requires no new structure. The name, description and input schema remain as they were, and a fourth key joins them as a sibling. When the request also includes Claude Platform's tool search tool (Claude 4.5 and later models), a dictionary with that key stays out of the initial context until a search finds it. The key is `defer_loading`, set to Python's `True`:

```python
weather_tool = {
    "name": "get_weather",
    "description": "Get the weather at a specific location",
    "input_schema": {
        "type": "object",
        "properties": {
            "location": {"type": "string"},
            "unit": {"type": "string", "enum": ["celsius", "fahrenheit"]},
        },
        "required": ["location"],
    },
    "defer_loading": True,
}
```